**The confirmation that can't be skipped**

Tom runs a moving company and has paid the same crew for years. He tells his assistant to stop asking for confirmation and just set up the pay each week.

The payroll-prep skill in Anthropic's small-business plugin keeps an approval gate here: nothing stages until the owner explicitly approves the run. Staging means preparing the run in the payroll system for the owner to submit. Before asking for approval, Claude states the number of people, total hours, total gross, total cash leaving the account, the pay date and the count of any flags the owner chose to leave open.

When an owner like Tom wants to skip the gate, the skill has Claude tell him once, without lecturing, that it stays. The reason given is that a wrong run cannot be taken back after direct deposit lands.